**Credentials for Zoom WebSockets in the Zoom Plugin for Claude**

The Zoom plugin is a partner-built Claude plugin for planning, building and debugging Zoom integrations, kept in the GitHub repository anthropics/knowledge-work-plugins. Its websockets skill includes a reference on environment variables, which names four standard keys for the `.env` file of a Zoom WebSockets integration: `ZOOM_CLIENT_ID`, `ZOOM_CLIENT_SECRET`, `ZOOM_ACCOUNT_ID` and `ZOOM_SUBSCRIPTION_ID`.

Two of the four are marked simply as required. `ZOOM_CLIENT_ID` is the OAuth app identity for WebSocket subscriptions, and `ZOOM_CLIENT_SECRET` is the secret of that OAuth app. A developer finds both in the same place, by following Zoom Marketplace -> OAuth app -> App Credentials.

The third key is conditional. The skill lists `ZOOM_ACCOUNT_ID` as required in S2S OAuth mode, where S2S stands for Server-to-Server. In that mode the value is used for the account-level token grant for service apps. Its location differs from that of the first two keys, since it appears in Zoom Marketplace under the Server-to-Server OAuth app credentials.

One further variable appears in the skill's reference but sits outside the group of four. `ZOOM_ACCESS_TOKEN` is classed as a runtime-only value, under a heading of its own, and is not counted among the standard `.env` keys. In the skill's scheme, then, the client ID, the client secret and the account ID are credentials looked up in Zoom Marketplace and kept as standard keys, while the access token belongs to the runtime-only category.